Tool descriptions can be withheld from the model at first when Claude connects to a remote Model Context Protocol (MCP) server through the MCP connector, a Messages API beta. This goes with the tool search tool, whose job is searching across large tool sets. The toolset below withholds the descriptions of all tools on a calendar server:

```json
{
  "type": "mcp_toolset",
  "mcp_server_name": "google-calendar-mcp",
  "default_config": {"defer_loading": true}
}
```

The boolean that does this, `false` unless you set it, is `defer_loading`.